**A paralegal and a developer tune Claude's lease summaries**

*Paralegal:* The property managers find these summaries too long and too heavy with legal terms. Do we need a different product?

*Developer:* No, we edit the prompt that we send to the Claude API. Its wording steers how verbose a summary is, how much technical terminology appears, and whether the view of the document is high-level or low-level.

*Paralegal:* Would a smaller model write more simply?

*Developer:* Model choice answers a different question. For legal summarization Anthropic recommends beginning with Claude Opus 5.6, because accuracy is essential. A smaller model such as Claude Haiku 5.5 is the one to try if our leases get so large or so numerous that cost matters.

*Paralegal:* Some leases say nothing about parking. I don't want a guess in that spot.

*Developer:* Anthropic's example prompt has wording for that, and we should copy it: `If any information is not explicitly stated in the document, note it as "Not specified". Do not preamble.` The first sentence gives a fixed marker for missing details. The second asks for no introduction before the summary.

*Paralegal:* The managers only want the parties from each lease. Must someone copy those out?

*Developer:* Not if we ask for every part inside its own XML tags, like this:

```
<parties involved>
- Sublessor: [Name]
</parties involved>
```

Our code can then parse out each section on its own after the reply arrives, and every summary keeps the same pattern. We are free to adapt the tags to the sections that our managers use.